Having Cyber Verification Program access, having any form of zero data retention, or belonging to a company that accepted the Enterprise Frontier Safeguards terms (beta, Claude Platform) changes how an organization moves from **Internal use** to **Customer use**. Those labels are the Verification Portal's answers for team-only use and for use by people outside the business. In cases such as these, the switch goes through Anthropic support.